Every `GET` request and every validation request sent to the Plugins API draws from one shared allowance of 300 requests per minute. The allowance belongs to the organization where the key was created, or to the parent organization for a key that has no organization of its own. A Claude Enterprise script that fetches many Plugins one ID at a time therefore uses the same allowance as those other requests, because Get Plugin, `GET /v1/organizations/plugins/{plugin_id}` in the Claude API, falls under this limit.